The social-content-engine skill in Anthropic's small-business plugin instructs Claude to extend the existing content calendar instead of rebuilding it. Claude opens the calendar first, reports what was published since the last run, what remains scheduled and where the gap begins, and then proposes continuing from that gap while checking the cadence with the owner. The skill's gotchas file gives this example:

```
Open the existing calendar first, then report:
  Published since last run: 6 posts (Jun 2 – Jun 24)
  Still scheduled:          4 posts (through Jul 6)
  Gap starting:             Jul 7

"I'll extend from Jul 7. Same cadence, three a week?"
```